**Is anything kept after a schema-constrained request?**

*Curious about the mechanics. I send Claude a prompt plus a JSON schema and get matching JSON back. Which of those pieces sticks around afterwards, and for how long?*

Only the JSON schema does. It is cached for up to 24 hours since its last use. Your prompts and Claude's outputs are not stored.

Claude Platform classes the zero data retention (ZDR) eligibility of structured outputs as qualified. Besides the schema cache, note that restrictions apply to Covered Models. The same terms cover strict tool use, which you turn on by setting `strict: true` on a tool: prompts and outputs are not stored, the schema is cached for up to 24 hours since last use, and the Covered Models restrictions apply.